**Which knobs on the Claude API make the model less capable when I turn them down?** *I've been burned by "optimizations" before and want to know where the danger is.*

Four levers exchange cost for intelligence: budgets, effort, model choice and multi-model architectures. Each of them alters what the model can do, and overshooting on any one costs you quality. For that reason they belong at the end of a cost effort. Work through the free wins first (prompt caching, input-token hygiene, loop hygiene, output-token hygiene and batch processing), since those lower spend without touching output quality. Reach for the four tradeoffs only afterward, and have an eval in place before applying them, because without one a saving cannot be told apart from a regression.